A technical writer documenting his team's Zoom sign-in flow keeps seeing two similarly named values in the developers' notes. He needs to state which one stays private, which one travels to Zoom, and how they are related.

Both belong to PKCE (Proof Key for Code Exchange), a security extension to OAuth 2.0. The OAuth skill of the Zoom plugin in anthropics/knowledge-work-plugins defines them this way. The `code_verifier` is a random string of 43 to 128 characters that the app generates and keeps secret. The `code_challenge` is the SHA256 hash of the `code_verifier`, and it is the value sent to Zoom with the authorization request. The app reveals the verifier only later, during token exchange, to prove possession. The guide shows this example pair:

```javascript
// code_verifier: "dBjftJeZ4CVP-mB92K27uhbUJU1p1r_wW1gFWFOEjXk"
// code_challenge: "E9Melhoa2OwvFrEMTJguCHaoeK1t8URWbuGJSstw-cM"
```